The on-call notes for a car-wash chain's membership server were copied from a team that uses Kubernetes, and every command in them begins with `kubectl`. This server's link to Claude Enterprise runs on one host with Docker Compose, so the developer needs the equivalent command for confirming the connection after a proxy change.

For an MCP tunnel in Claude Enterprise installed with Docker Compose, the check reads the log of the tunnel client, the component that connects to Anthropic. Change to the install's deployment directory first, then run:

```bash
docker compose logs tunnel-client | grep -E "relay authenticated|at capacity"
```

A `relay authenticated` line means that Anthropic accepted the connect token. The output passes when those lines list the install's route names and there is no `at capacity` line. A tool call through the tunnel is the test that follows.